A school yearbook platform pairs student names with Claude-written blurbs using Python's `zip`, first name with first blurb and so on. Proofreaders find the swimmer described as a cellist.

The Message Batches API can return results in any order, which might differ from the order of submission. In a two-request batch, for instance, `my-second-request` can appear in the results file ahead of `my-first-request`. Position is therefore unreliable, and results should always be linked to requests through `custom_id`, the unique label given to each request at creation. With the Python SDK, a dictionary keyed on that label replaces `zip`:

```python
import anthropic

client = anthropic.Anthropic()
by_id = {
    result.custom_id: result.result
    for result in client.messages.batches.results("msgbatch_01HkcTjaV5uDC8jWR4ZsDV8d")
}
```

If each student's request used a `custom_id` such as `student-0412`, then `by_id["student-0412"]` holds the matching result.